Only one rootless Docker host was tested with the claude-quickstarts `openshell/` sandbox demo, so its workaround for reaching the NVIDIA OpenShell gateway comes with a caveat. It depends on `10.0.2.2` reaching the host, which holds only if slirp4netns lacks `--disable-host-loopback`; the stock `dockerd-rootless.sh` normally supplies that flag, an untested case. On the tested host, `10.0.2.2` was added to the server certificate:

```
openshell-gateway generate-certs --output-dir ~/.local/state/openshell/tls --server-san host.openshell.internal --server-san 10.0.2.2
```

The gateway was restarted and remained bound to `127.0.0.1`. The config change in `gateway.toml`, under `[openshell.drivers.docker]`, was `grpc_endpoint = "https://10.0.2.2:17670"`.